# Lab notebook: changing one thing per turn in a Claude API conversation

Goal: note which check each change engages when `thinking` blocks are replayed under preserved thinking. The prefix check tests whether the conversation before a block is unchanged. The model check tests whether the current model reads blocks from the model that produced them. The conversation starts on `claude-opus-5` with an image supplied by URL.

| Turn | Change | Check engaged |
|---|---|---|
| 2 | Raised `max_tokens`, turned on `stream` | Neither |
| 3 | Changed effort in `output_config` | Neither |
| 4 | Moved the `cache_control` marker to the newest message | Neither |
| 5 | Re-signed the image URL, same file | Neither |
| 6 | Set `model` to `claude-opus-5-5` | Model check |

**Turns 2 and 3.** These parameters are not in the compared prefix today. The same holds for `temperature` and other sampling parameters, `tool_choice`, `metadata`, `stop_sequences`, `service_tier` and the `thinking` configuration itself.

**Turn 4.** Cache markers may be added, shifted or deleted anywhere with no effect on thinking validity.

**Turn 5.** The address changed and the content did not. A rotated or re-signed URL for an image or document passes when the bytes it serves are the same as before.

**Turn 6.** The prefix check ignores `model`, so this is not an edit. The change triggers the separate model check, whose name in reports is `model_binding_mismatch`. As of 2026-09-03, a model switch on the Claude API did not fail the request in either `prefix_mismatch_behavior` mode (`"error"` or `"drop_block"`): a block that the current model could not read was dropped, not rejected.